The `check_jti` control on a federation issuer (an OIDC identity provider registered for Workload Identity Federation) can be turned off, but doing so removes replay protection from every federation rule on that issuer. Treat it as a last resort, reserved for token sources that cannot rotate often enough. The preferred way to prevent `jti_reused` failures is to rotate the JWT in `ANTHROPIC_IDENTITY_TOKEN_FILE` well within the lifetime of the minted Anthropic token, so a new one is waiting before the Anthropic SDK refreshes its Claude API credential.